For a week of troubleshooting, a freelance developer had full prompts and responses sent along with his client's traces. When the work ended he deleted that line from the Terraform file and applied, yet the prompts kept showing up in the collector.

The line was `content_mode`, part of the `traces` settings of `anthropic_telemetry_destination` in the Anthropic Terraform provider. It decides what exported spans contain, and `content` adds model prompts, responses, and tool inputs and outputs. In Terraform, removing `content_mode` from the configuration leaves the destination at its current value, so a destination set to `content` keeps exporting content. The `metadata_only` default applies on create.

To go back, he has to state the value explicitly and apply:

```terraform
resource "anthropic_telemetry_destination" "example_telemetry_destination" {
  endpoint_url = "https://gateway.example.com"
  workspaces   = { all = {} }
  traces       = { content_mode = "metadata_only" }
}
```